The nextflow-development skill's troubleshooting reference, part of Anthropic's bio-research plugin, lists the nf-core pipeline exit codes that mean a run is out of memory, citing the nf-core docs. Codes 137 and 143 are fixed with the first setting below, or with the second for whole-genome sequencing (WGS):

```bash
--max_memory '32.GB'
--max_memory '64.GB'
```

Codes 104, 134, 139 and 247 have the same cause, and for those the advice is to increase `--max_memory`.